`role: "system"` entries inside `messages[]`, which carry operator instructions in mid-conversation, need no beta header in the Claude API and are accepted by thirteen models:

- Opus: Claude Opus 4.8, Claude Opus 5, Claude Opus 5.5, Claude Opus 5.6
- Fable: Claude Fable 5, Claude Fable 5.1, Claude Fable 5.2
- Mythos: Claude Mythos 5, Claude Mythos 5.1, Claude Mythos 5.2
- Sonnet: Claude Sonnet 5.5, Claude Sonnet 5.6
- Haiku: Claude Haiku 5.5

Claude Sonnet 5 is excluded. A listed model is not the whole condition, because the platform serving the request also affects availability.